**The `--cloud` follow-up command and hosting type**

The Claude Code follow-up command behaves the same whether the target cloud session is Anthropic-hosted or runs on a self-hosted environment:

```bash
claude -p "your message" --cloud <session-id>
```

A self-hosted environment, in public beta on Team and Enterprise plans, executes sessions on infrastructure your organization operates. For both kinds, the command posts one message from any machine logged in with `claude auth login`, and the same accepted ID forms and account and policy requirements apply.